Before treating a doubled Claude request as duplication, find out who emitted each OpenTelemetry span. One from the Anthropic SDK and one from the Claude API is the normal pairing, as both use an identical name. A second library that traces the SDK is a different matter: disable its tracing, or disable the SDK's, for example with `Anthropic(open_telemetry=False)` in Python. The values that separate an SDK span from an API span are the span kind and `service.name`.